**Link profile** is the button in Anthropic's Verification Portal that links a company's Claude organization to the applicant's user profile at a software vendor. It is the second of four steps in applying from that vendor's link. First, the applicant opens the link and signs in to the company's organization, or creates one and selects **Company or organization**. After **Link profile**, the applicant opens **Enterprise Frontier Safeguards** (in beta) among the offered programs and starts the application. Last come the prompts, where **From a platform's link** is the selection if the form asks how the company is applying.